**Q: I remember Claude Code killing my whole turn when a server error hit right after Claude finished thinking. Is that still how it works?**

No, that was the behavior before v2.1.284, when Claude Code ended the turn with the error at that point. From v2.1.284 on, Claude Code retries a server error or overloaded response that arrives after Claude has finished thinking but before it has started any text or tool call. A server error at that point is retried up to two times.

Earlier failures are retried too. Server errors, overloaded responses, and request timeouts that arrive before any of Claude's response has streamed are treated as transient failures, which Claude Code retries up to 10 times with exponential backoff before showing an error.